**Q: Hi all, first-time submitter here. Does every app in an Anthropic directory need a privacy policy? And what about outside services an app relies on?**

The requirement is conditional. The Anthropic Software Directory Terms call for a privacy policy if you, or the software you submit to an Anthropic directory, collect or share user information or other personal data. When that condition is met, you must provide a privacy policy for the software and actually adhere to it. You must also provide all applicable third-party privacy policies, which is where outside services come in. All of these policies have to tell users, clearly and accurately, what user information you and the third parties collect and how you and those third parties use and share it. Ensuring that they do so is your responsibility as the submitter.